A client that tracks built-in tool calls in a Claude Managed Agents session on Amazon Bedrock cannot rely on a single event type to learn how each call turned out. On the beta Stream Events endpoint, some results come under one name and some under another, so listening for only one would miss results. The two names to handle are `agent.tool_result` and `user.tool_result`.